**I assumed every skill in the Claude skills catalog was written by Anthropic staff. Correct?**

No. The Claude skills catalog is Anthropic's public catalog, but the skills in it are community-contributed. Anthropic's guide "Claude for the legal industry" lists the catalog among its resources and describes it as "useful for finding pre-built legal skills before authoring your own." In practice, a lawyer or legal operations specialist who is about to write a skill for Claude can look through the catalog first to see whether a pre-built legal skill already exists. The guide lists the catalog separately from the GitHub repository where Anthropic publishes its legal plugins.